**Q: We already have a commitment with Anthropic. I heard some of it can go toward buying Doppel. True?**

Yes, provided your organization is eligible. Doppel, the social engineering defense platform powered by Claude, is available to buy through Claude Marketplace. Eligible customers can put a portion of their Anthropic commitment toward the purchase. Two limits apply in that statement: the option depends on eligibility, and it concerns a portion of the commitment. Doppel's Claude Marketplace listing invites prospective buyers to contact the team to find the right path for their organization.